Two colleagues at a farmers' co-op grocery delivery service disagree over whose draft of the support assistant's instructions is better, and rereading them side by side has settled nothing. How well a Claude support prompt works is hard to know until it is deployed in a test production setting and put through evaluations.

Anthropic's customer support agent example builds a small application for that purpose from three parts: the prompt, the Anthropic SDK and Streamlit, a Python framework, for the user interface. It needs Python 3.10 or later and a Claude API key in `ANTHROPIC_API_KEY`, and it uses `claude-opus-5-6`.

```bash
pip install anthropic streamlit python-dotenv
streamlit run app.py
```

A `ChatBot` class in `chatbot.py` handles the SDK calls, and `app.py` holds the chat screen. Each draft can then be run and evaluated against the co-op's success criteria.